Taking responsibility for AI-assisted work is a skill that learners practice in "AI Fluency: Framework and foundations," an open online course on Claude Academy. The practice is divided into three named areas, which are Creation, Transparency, and Deployment. All three fall under a single competency of the course's 4D framework for human-AI collaboration, and that competency is Diligence.